Two hours down to twenty minutes is how HubSpot's Daniel Jacobson described the drop in time from idea to reviewable draft for his memos and decision docs. The first version he receives is typically 60 to 70% of the way to its final shape, and he spends his revision tightening claims, removing hedge language and adding his own take. Jacobson, Director of Product Management for Developer Products, attributed this change to drafting in Claude Cowork.